**Q: I had a long call yesterday and I've already forgotten half of it. Can Claude's RingCentral plugin remind me what was said, and tell me if there's a recording?**

The call-recap skill in the RingCentral plugin for Claude is meant for this situation. It finds a specific recent call and recaps it with three things: AI notes, excerpts from the transcript, and whether the call was recorded.

Its search is scoped to the call history of the authenticated RingEX Phone user, meaning the person signed in, so the call has to be in your own history. The plugin's listing says the skill is used when a user asks for a recap. Note that the recap draws on transcript excerpts, and on the recording question it tells you whether one was made.